**Would lowering my request rate or waiting for off-peak hours fix "cannot currently evaluate retention overrides for this page" from the Compliance API?**

Load isn't the cause, so slowing down doesn't address it. The full 503 message is "The local-sessions index cannot currently evaluate retention overrides for this page. Try again later." It means that a retention or data-handling setting applying to one or more sessions in your requested range could not be evaluated yet. That depends on the data and settings of the organization that ran the session.

Although its type is `overloaded_error`, the condition can persist for an extended period. Don't leave a paginated walk of local sessions (those run on users' machines) open waiting for it to clear; return to the affected sessions on a later run.